Opening an internal investigation means setting up a privileged workspace, a log and interview routing, and claude-for-legal's employment-legal plugin does this with `/employment-legal:investigation-open`. When a new country is on the company roadmap, the employment-law workstream is planned through `/employment-legal:expansion-kickoff`. A wage/hour question about a multi-state workforce, checked against the jurisdictions where the company has employees, goes to `/employment-legal:wage-hour-qa`.